# Decision guide: answering Claude Code's LSP plugin recommendation dialog

In a terminal session, Claude Code may show a dialog titled **LSP plugin recommendation**. It names a code intelligence plugin, which connects Claude Code to a language server so that Claude gets diagnostics and symbol lookup for one language. The four choices differ in how far they reach.

| Your situation | Choice | Effect |
| :- | :- | :- |
| You want Claude to see this language's errors | **Yes, install** | The plugin is installed for your user account |
| You want to decide later | **Not now**, or **Esc** | The dialog closes, and a later session can ask again |
| You don't want this one plugin | **Never for this plugin** | Only that plugin stops being offered |
| You want no suggestions at all | **Disable all LSP recommendations** | The dialog ends for every language |

After **Yes, install**, watch for the words `restart to apply`. When they appear, the language server loads only once you start a new session.

Leaving the dialog unanswered has its own consequence. Claude Code closes it after 30 seconds and records it as ignored, and that tally carries over between sessions. At five ignored dialogs the recommendations end, exactly as if you had picked **Disable all LSP recommendations**. To postpone deliberately, pick **Not now** instead of letting the timer expire.

**Never for this plugin** can be undone. Claude Code keeps the refused plugins in the `lspRecommendationNeverPlugins` list in `~/.claude.json`, its own configuration file. Delete the plugin's `name@marketplace` id from that list, such as `lua-lsp@claude-plugins-official`, and the plugin can be offered again.